**Design systems and Motion capabilities**

Design systems and Motion are capabilities in custom roles, which are available to Claude Enterprise plan organizations. Design systems gives members the ability to create and edit design systems. Motion gives them the ability to make short motion pieces, which play in place and can be exported as video. Owners, Primary Owners, and custom roles with the Identity & Access permission set to "Can manage" manage these roles in Organization settings > Roles.